**Choosing how often `apiKeyHelper` credentials refresh**

If Claude Code gets its credentials through `apiKeyHelper`, you can decide how frequently they are renewed. A refresh every fifteen minutes, for example, corresponds to `900000`, because the interval is counted in milliseconds. That number goes into the environment variable `CLAUDE_CODE_API_KEY_HELPER_TTL_MS`. Under the `env` key of a settings file, it applies each time `claude` runs:

```json
{
  "env": {
    "CLAUDE_CODE_API_KEY_HELPER_TTL_MS": "900000"
  }
}
```